**Q: My reading of "Ship Your First Managed Agent" is that a custom tool lets the cloud agent run a function on my own laptop, while a skill is just instructions. Is that accurate?**

Yes, that matches how Anthropic's workshop describes these two Claude Managed Agents features. A skill is a folder of instructions that the agent loads on demand, and skills are published as versions. The workshop has two: `incident-triage-runbook` and `postmortem-report`.

With custom tools, the agent in the cloud calls functions on your laptop over the event stream. In the workshop's dashboard these appear as `local` calls, which run in `handle_tool()`, while `sandbox` calls run in the agent's cloud container.